The director of an economic development office wants to run AI workshops for local businesses but has no material or method for teaching them.

Anthropic launched the Claude SMB Trainer Program for organizations like hers. It is an initiative to bring Claude workshops to small and medium-sized business communities across the United States. Lina Ochman, Anthropic's Head of U.S. SMB, explained the reason in September 2026: the Claude SMB Tour showed that owners were excited by AI but lacked the resources and community needed to adopt it at scale, and Anthropic knew it couldn't meet the need alone. She said the program would kick off with two sessions, in San Francisco and New York City. Those sessions were to give community and AI partner organizations tools to help others learn AI fluency best practices, inspired by Anthropic's SMB-focused course, along with hands-on learning.